The `@beta_tool` decorator belongs to the tool helpers of the Anthropic Python SDK, which support tool use, also known as function calling. It is imported from the `anthropic` package and applied to a pure Python function. From that function's signature and docstring it generates the tool schema.

```python
from anthropic import beta_tool


@beta_tool
def get_weather(location: str) -> str:
    """Get the weather for a given location.

    Args:
        location: The city and state, for example, San Francisco, CA
    """
    return "Sunny"
```

In this example the signature is `get_weather(location: str) -> str`, and the docstring describes the tool and its `location` argument.